The `claude-code/settings/` directory in the GitHub repository anthropics/claude-code-playground collects example `settings.json` files for Claude Code, along with fragments of such files. Its examples cover permissions, environment, hook registration, and model and tool preferences. The directory is one of several under `claude-code/`, which records how people on the team actually configure Claude Code. Everything there, the settings examples included, is a personal setup shared as-is and is not a recommendation.